**Runbook: three operator questions about Claude Managed Agents**

**"What work is waiting for our self-hosted sandbox?"** Call `GET /v1/environments/{id}/work`, which lists the pending work for a self-hosted sandbox. The endpoint became available on Claude Platform on AWS on June 10, 2026. There, the IAM action that authorizes it is `GetEnvironment`, so check for that action when granting an operator access to the call.

A second endpoint reached Claude Platform on AWS a day earlier and uses a different action. The Compliance API's Activity Feed is authorized by `ListComplianceActivities`.

| Endpoint on Claude Platform on AWS | IAM action |
|---|---|
| `GET /v1/environments/{id}/work` | `GetEnvironment` |
| `GET /v1/compliance/activities` | `ListComplianceActivities` |

**"Which thread sent this webhook?"** For events whose names match `session.thread_*`, read the `session_thread_id` field. It was added on June 9, 2026, and names the multiagent thread that triggered the event. Include it in alert text so that whoever is on call can go straight to the right thread.

**"A session started and nobody launched it. Why?"** See whether a scheduled deployment is responsible. Scheduled deployments, part of Claude Managed Agents since June 9, 2026, run sessions on a cron schedule. They remove the need for a scheduler that the team maintains, which means that a session can begin with no trigger from your own systems. Compare the session's start time with the deployment's cron schedule.